A director of platform engineering keeps hearing the same question after each incident: who was supposed to own this? Her group mixes people with several AI agents, and other teams want copies of the agents that work well.

Anthropic's article "Building effective human-agent teams" (June 24, 2026, by Kristen Swanson of Anthropic's Education team) describes an Anthropic engineering team that created rosters codifying human and agent roles. The team found that specific roles help humans track where responsibility lies, for single tasks or for a whole team's responsibilities. Writing skill files to define an agent's role made specialization easy and let people across the company quickly stand up other agents of the same type. As projects grew more complex, the team added agents for new areas, such as a release manager agent for new software releases. The article says these methods let people's mental model scale as agents multiply.